An empty file, an error status or an export that never leaves pending can each result from triggering a TRES Finance report with only the usual export parameters. Three reports behave this way: `ROLLUP_BREAKDOWN` comes back empty, `COST_BASIS_INVENTORY` errors, and `ARCHIVED_BALANCES` stays pending when its commit snapshot is absent. These special cases are listed in tres-report-create, the skill in the TRES Finance plugin for Claude Code that generates reports over GraphQL.